**Campaign, canvas, and catalog tools in the Braze connector for Claude, compared**

Campaigns, canvases, and catalogs are three of the 16 categories of Braze tools that the Braze connector in the Claude marketplace makes available to Claude. The connector's listing also names events, KPIs, templates, and the media library among the 16. The three groups compared here all use the `get_` prefix, but they differ in size and in how their names are built.

| Category | Listed tools |
|---|---|
| Campaigns | `get_campaign_list`, `get_campaign_details`, `get_campaign_dataseries` |
| Canvases | `get_canvas_list`, `get_canvas_details`, `get_canvas_data_series`, `get_canvas_data_summary` |
| Catalogs | `get_catalogs`, `get_catalog_items`, `get_catalog_item` |

Campaigns and canvases run nearly in parallel. Each has a tool ending in `_list`, a tool ending in `_details`, and a data series tool. Canvases have a fourth, `get_canvas_data_summary`, which makes four canvas tools against three campaign tools.

One spelling difference is easy to miss. The campaign tool writes "dataseries" as a single word, in `get_campaign_dataseries`, while the canvas tool separates the two words with an underscore, in `get_canvas_data_series`.

Catalogs use another pattern. None of the three catalog tools ends in `_list` or `_details`. The names rely on singular and plural nouns: `get_catalogs` refers to catalogs themselves, while `get_catalog_items` and `get_catalog_item` refer to items and differ only by a final "s."